Given an automatic pass-or-fail signal, such as a checker that inspects each result, paying for deep thinking on every task is avoidable. Claude can attempt everything cheaply, and the expensive setting is reserved for whatever the checker rejects. Money is the reason to do this, and a quality lift is not. The estimate must include what the checking costs, and rejected tasks take twice the wall-clock time. On the Claude API this lever is known as re-running failures at higher effort, using `output_config.effort` on models that support it.